A team choosing where to run image analysis with Claude will find stable support across several clouds. AWS users have Amazon Bedrock, Amazon Bedrock (bedrock-runtime) and Claude Platform on AWS. Google Cloud users have Claude Models on Google Cloud in both the Anthropic managed and Google managed forms. Microsoft Foundry and the Claude API itself complete the list. The feature is called vision. Its stable status does not mean identical behavior everywhere: Bedrock, bedrock-runtime and the Google-managed option accept images only as base64.